**Q: Go SDK, sent `search_result` blocks with citations on. Where's the cited text?**

Look at the `Citations` field of each `TextBlock` in the response. When Claude cites passages that you supplied as `search_result` blocks (your own retrieved text) through the Claude API, the Anthropic Go SDK attaches the cited text to the text blocks themselves. Because the field is per block, loop over all of `response.Content`, where `response` is the value returned by `client.Messages.New`:

```go
for _, block := range response.Content {
    switch variant := block.AsAny().(type) {
    case anthropic.TextBlock:
        fmt.Println(variant.Text)
        fmt.Println(variant.Citations)
    }
}
```

The `AsAny()` type switch gives you the concrete `anthropic.TextBlock`. Its `Text` is the answer text, and its `Citations` holds what that block cited.